Error code 7, Invalid_Parameter, is returned by `sdk->initialize(initParams)` in the Zoom Video SDK for Linux under three conditions listed by the Zoom plugin's troubleshooting guide. The first is a wrong domain: it must be `"https://zoom.us"`, including the protocol, and plain `"zoom.us"` triggers the error. The second is PulseAudio not running, which headless Linux requires. The third is a missing `~/.config/zoomus.conf` file.